**Q: We already run our own search server and don't want Brave, Tavily or Exa. Can Claude Desktop's built-in web search use ours?**

Yes. In Claude Desktop on third-party (3P), set `provider` to `custom` in the `websearch` entry of `managedMcpServers`, and put your server's address in `customUrl`:

```json
{
  "managedMcpServers": [
    {
      "name": "Web search",
      "server": "websearch",
      "provider": "custom",
      "customUrl": "https://search.internal.example.com/v1/search",
      "headersHelper": "/opt/org/bin/search-headers",
      "toolPolicy": { "web_search": "allow" }
    }
  ]
}
```

The `headersHelper` executable prints the auth header as a flat JSON object to stdout, and for `custom` it should output whichever header your server expects. The helper path here is for macOS and Linux. Your perimeter firewall and proxy must also allow the host of `customUrl`.